Hobbyists use a genealogy assistant that searches the web for parish records and ship manifests, often for hours. Its developer wants old search output to fall away automatically and has no wish to tune numbers yet.

Tool result clearing, a context editing strategy in beta on the Claude API, can be enabled by naming only its type. In the Python SDK:

```python
client = anthropic.Anthropic()

response = client.beta.messages.create(
    model="claude-opus-5-6",
    max_tokens=4096,
    messages=[{"role": "user", "content": "Find 1890s passenger lists for Bremen"}],
    tools=[{"type": "web_search_20250305", "name": "web_search"}],
    betas=["context-management-2025-06-27"],
    context_management={"edits": [{"type": "clear_tool_uses_20250919"}]},
)
```

All remaining options take their defaults. Clearing begins once the prompt exceeds 100,000 input tokens, and the 3 most recent tool uses are kept. The oldest results go first, each replaced by placeholder text telling Claude that it was removed. By default the tool calls themselves remain. Each clearing invalidates cached prompt prefixes.